Stopping a prompt before Claude ever reads it requires a check that happens ahead of inference. Claude Enterprise organizations can get that check by running an HTTPS service, called an AI security server, themselves or through a security vendor. Anthropic passes the conversation transcript of a governed prompt to this service and waits for it to answer allow or deny, and denied requests go no further toward the model. This inline way of enforcing data policies is named Inference hooks.